Checklist request: programmatic tool calling, Anthropic Java SDK. Which pieces, and is it beta?

Not beta, so use `client.messages()`. Programmatic tool calling lets code execution act as the caller of one of your tools, and the types involved are `CodeExecutionTool20260120`, `Tool` and `ContentBlockParam`. Two builder calls are specific to the feature. On the `Tool`, allow code execution as a caller:

```java
.addAllowedCaller(Tool.AllowedCaller.CODE_EXECUTION_20260120)
```

On the request that follows, send back the container id from Claude's previous response:

```java
.container(response.container().get().id())
```

The dates line up: the `20260120` in the allowed-caller constant is the same as in the tool class name. The first call belongs to the tool definition and the second to the follow-up request's builder, where `response` is the message you just received.